**Q: Claude directory plugin submissions: checked right away, or only later?**

Right away. Each plugin submitted through Anthropic's Claude directory submission portal is validated and safety-scanned as soon as the developer sends it. That applies to every submission, so it covers both forms that the portal accepts: a remote MCP server, and a GitHub repo bundling MCP servers and skills. Validation and the safety scan happen on sending, and the portal also shows the plugin's review status and any recommended changes. The portal is open to developers on paid Claude plans.